A "cost win with the wrong mechanism" is a candidate change that lowers the bill of a Claude-powered app by some route other than the one predicted for it. An eval-driven cost-reduction search rejects it under the mechanism gate, the adoption gate requiring the predicted cause to appear in the measurements. The saving is treated as an unexplained confound, one that will not survive contact with production.